The payroll-prep skill in Anthropic's small-business plugin requires a payroll journal entry to balance, with debits equal to credits. It treats an entry that does not balance as a sign that something in the underlying figures is wrong. Claude is told to say so and stop, and not to plug the difference to a suspense account, a holding account for the unexplained amount. The skill's reasoning is stated in one line: "A forced balance hides the error permanently."